The association rules of the `crm-autopilot` skill, in Anthropic's Small Business plugin, govern how HubSpot records are linked. Every activity must be associated with the deal and with at least one contact. If a contact is created on the fly while an activity is being logged, it is associated with the deal in the same operation, so the activity shows up on both the contact and deal timelines. During activity logging, a contact is associated with a deal only if it actually took part in that email thread or meeting.